After a new version of an internal plugin was published, Wale heard from colleagues at his Claude Enterprise organization that nothing seemed to have changed. He wants to compare the newest version with the one being served.

Get Plugin (`GET /v1/organizations/plugins/{plugin_id}`) in the Claude API's Plugins API reports the two separately. Its example response includes these fields:

```json
{
  "latest_version_id": "pluginver_01KaZmQpRsTuVwXyZ2b4c6d8",
  "served_version_id": "pluginver_01K9wPcHd4Rm2Tx8Vq6Ln3Sb",
  "served_version_pinned": true
}
```

Both `latest_version_id` and `served_version_id` hold `pluginver_` IDs, and the two can differ, as they do here. The boolean `served_version_pinned` sits alongside them and is `true` in the example. Wale fetches his plugin, compares the two IDs, and notes the value of `served_version_pinned`. A script that reads only `latest_version_id` would miss the difference.